**The steps-versus-outcome exercise in Claude**

The steps-versus-outcome exercise in AI Fluency for Scientists (beta) on Claude Academy gives Claude one problem in two forms: as instructions (steps) and as a desired result (outcome). Run each prompt in its own new chat so that Claude can't see the first result. If memory is on, turn it off for that chat only, before sending the first message. Afterwards, compare how much the results overlap and what Claude considered with the outcome prompt that the steps left no room for.